**`agent.tool_use` and `agent.tool_result` events for memory access**

`agent.tool_use` and `agent.tool_result` are the event types in a Claude Managed Agents session's event stream that show the agent reading or writing a mounted memory store. A memory store, in beta, is a collection of text documents that persists across sessions. These are the ordinary tool events, emitted for whichever tool touched the mount. The agent works on the store with the same file tools it uses for the rest of the filesystem.